An indie record label hooked its newsletter service to an agent to summarize subscriber replies. The tool list includes one that sends a campaign to everyone, and a leftover connection from an old experiment is still configured.

An MCP toolset on Claude Managed Agents (beta) enables every tool its server exposes by default. Three changes narrow it:

1. Remove the servers that the agent does not use.
2. Set `default_config.enabled` (java, php: `defaultConfig.enabled`; csharp, go: `DefaultConfig.Enabled`) to `false` and enable tools by name. Tools that the server adds later then stay off.
3. For an MCP tool that writes, use `always_ask` if its changes cannot be undone, or if text in a tool result should not be enough to make it run.

The third step matters whenever the agent reads MCP results or repository files. Subscriber replies arrive as MCP results, and a sent campaign cannot be recalled.